An MCP tunnel, the path from Claude to a Model Context Protocol (MCP) server in your private network, is set up per product. To use one server in both Claude Platform and Claude Enterprise, get access for each product and set up a tunnel for each. Claude Platform access is a request to join the research preview, and Claude Enterprise access comes through your Anthropic account team.